**Q: My unit mixes some economics with competing viewpoints and a final comparison. What organizers would the `k12-lesson-differentiation` skill suggest for those kinds of thinking?**

A: Anthropic's skill pairs each with its own primary scaffold, the main support picked for a given type of thinking, in a table in its social studies reference. For economic decision-making and trade-offs, the match is a cost-benefit or scarcity organizer. Work on multiple perspectives or point of view calls for a two-column perspective organizer. Comparative or synthesis thinking is paired with a T-chart or an evidence synthesis matrix.